In the EFS setup guide, "Check your setup" holds the steps for verifying Enterprise Frontier Safeguards (EFS, in beta) in an internal organization. An internal organization is the separate organization in which a company that serves Claude to customers runs its own staff's use of Claude. Verification follows the three earlier stages: creating or linking that organization, waiting for any copy of Legacy zero data retention (Legacy ZDR), and setting up EFS in a new workspace there.